**Q: One of the shell commands embedded in my Claude Code skill errored out, and Claude acted as if the skill didn't exist. Shouldn't it just leave that one spot blank?**

No. In a Claude Code skill, the `` !`<command>` `` syntax runs a shell command before the skill content is sent to Claude and replaces the placeholder with the command's output. These are called injected commands. When one of them fails, the whole invocation aborts, not only that placeholder, and Claude never sees any of the skill content for that invocation.

```markdown
- PR diff: !`gh pr diff`
- PR comments: !`gh pr view --comments`
```

If either line above fails, you get `Shell command failed for pattern "..."`. The error message includes the command's output, so read it to see what went wrong.